**Q: If I reply to a background Claude Code session and the send fails, is my message gone?**

On v2.1.208 and later, no. Claude Code v2.1.208 began saving a reply that can't be delivered, whether because the background service is unreachable or because the send fails. The saved reply is sent as the session's next prompt when the session's process starts again.

Before that release, a reply lost while the background service was unreachable was discarded. This applies to background sessions, the conversations that keep running without a terminal attached and that you manage in agent view (`claude agents`, in research preview). Delivery is tied to the process starting again, so the saved reply waits until that happens.